**Troubleshooting the late stages of a Claude cost-reduction search**

These entries apply to an eval-driven search that lowers the cost of a Claude-powered app by choosing a model, an effort level and a prompt. A cell means one model tier at one effort level.

**A tuned prompt lost its gains after a model swap.** Prompt wins are tied to the model they were tuned on. Improvements of +30 and +15 points, measured on two model families, were each model-specific. One newer model's failure mode could not be fixed from the prompt at all, so further edits may not help.

**Deleting prompt scaffolding did not reduce cost.** Look at turn count and context growth. In one measured case those two bound per-run cost, and removing opener text saved nothing, even though it included a plan-file instruction followed in 17 of 20 runs alongside a forced-reasoning ritual that was wholly ignored.

**Cleanup rounds keep repeating with no savings.** The round lacked a stopping condition. Register a cost bar beforehand and state that missing it means the prompt lever is exhausted, so the no-win is recorded and the lever closed.

**A cheaper cell was ruled out before the prompt changed.** That verdict has expired. One migration saw its mid-tier, low-effort cell rise from 0.64 to 0.98 once the dated prompt had a transcript-driven cleanup on the frozen model. Re-test a single neighbor: effort one notch down, or the next tier down at the effort that just passed.